Marisol manages a small apartment building and has a twelve-page lease saved as a PDF. She wants Claude's help marking it up, but she also wants to see each round of changes before more are added.

The `/pdf-viewer:annotate` command fits this. It belongs to the PDF Viewer plugin in Anthropic's GitHub repository anthropics/knowledge-work-plugins, and it annotates a PDF collaboratively. Claude walks through the document with the user, proposing and applying annotations section by section, and the user reviews each batch in the plugin's live interactive viewer before Claude continues. The command takes a path or a URL to the PDF, and its argument hint is `[path-or-url]`. Marisol types:

```
/pdf-viewer:annotate lease.pdf
```

Had the document been online, she could have given its URL in place of the file path.